**Create, List and Get Federation Rule (Anthropic beta Organization API)**

Create Federation Rule, List Federation Rules and Get Federation Rule make, list and fetch federation rules in Anthropic's beta Organization API. Their methods and paths, in that order, are:

```
POST /v1/organizations/federation_rules
GET /v1/organizations/federation_rules
GET /v1/organizations/federation_rules/{federation_rule_id}
```

The credential for all three is an OAuth access token with the `org:admin` scope. Admin API keys are not accepted.